A dental office administrator sees that a receptionist took five paid days off and isn't sure that much time was left. She could work it out from how fast time off builds up, and she wonders whether Claude will do the same.

The payroll-prep skill in Anthropic's Small Business plugin flags PTO (paid time off) taken beyond the available balance, but it does not calculate that balance. The number comes from the payroll system's own figure: `get_time_off_balances` for a business on Gusto, or the policy balances in QuickBooks Payroll. The skill's rules say the balance is "never an estimate from accrual rules."

If the five days exceed what Gusto or QuickBooks Payroll shows, Claude raises a flag to the business owner. Like every check in the skill, it changes nothing, so the decision stays with the owner.